**Could someone paste a sample marketplace record from the Claude Enterprise Plugins API? I have no key yet and want to mock it.**

Here is one, with every field present:

```json
{
  "type": "plugin_marketplace",
  "id": "marketplace_01VbNcMxZaSdFgHjKlQwErTy",
  "name": "engineering-tools",
  "owner": { "type": "organization" },
  "source": "github",
  "sync_status": "success",
  "last_sync_ended_at": "2026-09-10T22:15:03Z",
  "last_sync_read_sha": "9fceb02d0ae598e95dc970b74767f19372d61af8",
  "default_installation_preference": "available",
  "created_at": "2026-06-12T08:45:00Z"
}
```

Three rules will keep your mock realistic. The `name` is set for the whole life of the marketplace, so your fixtures should never show it changing. The `owner` object is shaped the same way as the `owner` on a plugin, which lets you reuse one type for both. And `source` accepts four values only: `manual`, `github`, `gitlab` and `public_git`. The `type` value is `plugin_marketplace`.